Cross-repo support was a feature planned in the Claude Code GitHub Action roadmap, which outlined the action's path from beta to `v1.0`. The roadmap described it as a way to "Enable Claude to work across multiple repositories in a single session". It is listed without strikethrough in ROADMAP.md of anthropics/claude-code-action, and like every item there it was subject to change based on user feedback and development priorities.